Claude Desktop on 3P discards a gateway URL from a bootstrap server when its origin differs from the origin of `bootstrapUrl`. A deployment whose gateway lives on another origin has two ways around this: set `bootstrapOidc`, which removes the limit, or supply the URL through the Enterprise Admin Console, an MDM profile or the local configuration file, where the check is not made. The rule is called origin pinning, and it applies to `inferenceGatewayBaseUrl`.